**`PermissionDenied` hook: meaning of `retry: true`**

The `PermissionDenied` hook in Claude Code can carry `retry: true`, and version 2.1.331 changed the message that this value gives Claude. The instruction is now conditional: Claude is told to make the refused call again only if the user asked for that call.

```
retry: true
```